`retrieve`, `update` and `remove` on `client.beta().organization().workspaces().members()` each act on one workspace member in the Anthropic Rust SDK. All three beta methods target `/v1/organizations/workspaces/{workspace_id}/members/{user_id}`. `retrieve(MemberRetrieveParams)` sends `GET` and returns `BetaWorkspaceMember`. `update(MemberUpdateParams)` sends `POST` and also returns `BetaWorkspaceMember`. `remove(MemberRemoveParams)` sends `DELETE` and returns a different type, `MemberRemoveResponse`.

```rust
// params: MemberRetrieveParams -> BetaWorkspaceMember
client.beta().organization().workspaces().members().retrieve(params).await
```